Cancellation of the Claude Pro plan is open to subscribers at any time. The plan is set by default to renew automatically at the close of every billing period, monthly or annual, but that default does not bind you to keep paying. If you decide not to continue with Pro, you can cancel your paid plan whenever you choose.